The "Performance comparison" line in the portfolio-rebalance-review drift-analysis template of Anthropic's Claude for Financial Advisors plugin sets the current book (the household's existing holdings) against the proposed book. It is included only when two conditions hold: the advisor asked for the current-against-proposed comparison, and the proposed book was saved. It reports the periods for which both books have history and the difference between them. Where a recently added holding narrowed the shared window, it says how short that window is.